`created_at` on a Safety Case starts the clock for answering it. Anthropic sends the case, the organization investigates its flagged messages, and then the organization reports what it found in a single request to the beta Safety Cases API, no later than 7 calendar days after that timestamp. That request closes the Safety Case, which means the response cannot be edited afterward.